Listing projects and environments from Claude is the job named by `fe_list_projects_and_environments_tool`, and getting `fme` metrics is the job named by `fe_get_fme_metrics_tool`. Both share the `fe_` prefix with a larger set of tools for feature flags and feature flag rules, though neither has "feature_flag" in its name. They are included in Wingify, the Claude marketplace plugin that helps teams analyze experimentation performance and manage testing campaigns.